The Compliance API is a retrieval interface for security, legal, and compliance teams at Claude Enterprise organizations. It returns six kinds of data: activity, chats, files, projects, session transcripts, and users. The purpose of that retrieval is audit and export. The organization calls Anthropic's API to get the data, and it does so after the fact, in contrast to Inference hooks, which allow or deny governed requests inline before inference runs.